**Applying a Claude Enterprise custom role to a team**

A custom role reaches people through the groups assigned to it. To give a team such as Engineering or Marketing the access a role defines, an admin creates one group per team or tier, assigns that group to the relevant custom roles, and adds the members. Those members also need their own role changed to "Custom" before the grants apply. Group creation starts with the "Add group" button in Organization settings > Groups on a Claude Enterprise plan.